**Q: If two of our systems disagree on time, won't something just throw an error? Why does Claude for Manufacturing make such a fuss about it?**

No error appears, and that is the danger. The onboarding reference `time-config.md` in the Claude for Manufacturing plugin calls a misaligned timestamp "a hole that looks like a value." A missing field would be visible, but a shifted timestamp is present, well-formed and wrong by an hour. Any later step that correlates records from different systems inherits that hour of error, and its output still looks perfectly reasonable. This is the reason the plugin ranks cross-system timestamp alignment among its highest-risk correctness issues and settles it during the onboarding time interview.